Two co-founders with a prototype and a tight budget want to build on Anthropic's models and wonder whether early companies can get help with the cost and with growing afterward. The Claude Startups Program addresses both needs. As described on Anthropic's Problem Solvers page (claude.com/problem-solvers), the program gives founders three things: credits to build on Claude models, a community, and resources to support growth.

The credits speak to the pair's budget question, while the community and resources speak to the growth question. The program is mentioned at the close of the page, after its profiles of leaders from Cursor, Legora, Lovable, Replit, Cognition and Genspark, all companies building on Claude.